The Docsworth plugin for Claude Code ships with an MCP server. According to the plugin's listing in the Claude marketplace, this server "cites only canonical pages inside their review SLA." Two conditions therefore govern what it cites: the page has to be canonical, and it has to be within its review SLA, where SLA stands for service-level agreement. The server is one part of what the listing calls team-owned, verified engineering knowledge.